Ravi, an event planner on a Pro plan, is on a voice call in Claude Duet for Mac while scrolling a spreadsheet. He says, "Draft a note to the florist," and Claude begins although he never clicked anything. His friend at a company on an Enterprise plan tries the same thing from another app, and nothing happens until she returns and clicks.

Both results are expected. During a call, started with "Talk with Claude" or Control-Command-T, Claude may act on requests it hears without waiting for the user to click "Send." On Enterprise plans, where the app is in private beta, and in some organizations, requests heard while the user is in other apps wait for "Send."

Ravi should treat a request spoken aloud on a call as one that Claude may carry out.